An office manager at an architecture firm can't work out why a new hire's invitation hasn't gone through, so she writes to Anthropic support from claude.ai. Her firm runs Claude Desktop through the Enterprise Admin Console, where Anthropic holds the user list and saved settings while prompts go to the firm's inference provider. She knows that her Claude Desktop conversation history stays on her laptop and assumes that the support thread works the same way.

Support messages are handled differently. Anthropic and its support vendor both store each conversation that an administrator or user sends to Anthropic support from claude.ai. The stored conversation can include her name, email address, account ID, and role. It can also include details of her organization, such as its name and plan.